Some controls in claude.ai Security posture get no rating even after a person records an attestation about them: information-only controls that lack a recommended value, controls that do not apply, and controls that could not be read. Their result is `descriptive`. A different case is the manual control, which depends on a person because Anthropic cannot read the setting. With no attestation in effect, its result is `not_attested`.